**Q: My Claude message box has no Chat/Cowork switch. How do I set up something recurring?**

A message box without the "Chat" and "Cowork" options means you're on the new Claude experience, which combines chat and Claude Cowork. There you can create a scheduled task from any conversation. Start by describing the task and how often it should run, for example: "Every Monday at 9 AM, summarize last week's messages in my team's Slack channels." Answer whatever Claude asks about the schedule or the task itself. Claude then proposes a task name, a schedule, and instructions. Review those three, and click "Schedule."